**What model string do I use for Claude Mythos 5.1 on Microsoft Foundry and Google Cloud? Same as the Claude API?**

Yes, it's the same string. Use `claude-mythos-5-1` on each of these four platforms:

- Claude API
- Microsoft Foundry
- Claude Models on Google Cloud (Google managed)
- Claude Models on Google Cloud (Anthropic managed)

Both Google Cloud offerings share that ID, so you don't need a different value depending on whether Google or Anthropic manages the service. Amazon Bedrock is the exception, because its IDs carry a prefix. Keep in mind that Claude Mythos 5.1 is available only to organizations verified through Anthropic's verification programs.